A furniture retailer submits thousands of product-description requests to Claude in one bulk job. Ten minutes later, the developer spots a typo in the prompt template and wants to stop the run before more flawed copy is written.

The job is a Message Batch, a group of Messages requests that the Message Batches API processes asynchronously. A batch that is still processing can be stopped through the cancel endpoint. In the Python SDK, the developer passes the batch ID to `client.messages.batches.cancel`, which returns the batch object:

```python
import anthropic

client = anthropic.Anthropic()

MESSAGE_BATCH_ID = "msgbatch_01HkcTjaV5uDC8jWR4ZsDV8d"

message_batch = client.messages.batches.cancel(MESSAGE_BATCH_ID)
print(message_batch)
```

The ID comes from the response that created the batch, or from listing batches with `client.messages.batches.list`.